**Q: When Anthropic's fluency report says a user "iterates," what counts, and does it go along with other skills?**

In the AI Fluency Index (February 2026), iteration and refinement means building on previous exchanges to refine your work, rather than accepting Claude's first response and moving to a new task. It appeared in 85.7% of the sampled Claude.ai conversations.

It was strongly associated with the other behaviors measured. Conversations with iteration and refinement showed 2.67 additional fluency behaviors on average, roughly double the rate of 1.33 in non-iterative conversations. Those additional behaviors include things like clarifying a goal, providing examples and questioning Claude's reasoning.